Rafael writes instructions for a museum's exhibit-label agent, telling it to open a folder in its sandbox and read the curators' style decisions from earlier jobs. The agent is going to run on Amazon Bedrock, and he can't work out which folder path to give it.

On that platform there is no such path. The style decisions belong in a memory store, the beta Claude Managed Agents feature that persists information across sessions. An agent on Amazon Bedrock gets to a store by using memory tools that the service runs. The store is not mounted as a directory in the sandbox, so instructions that point at a folder don't match how access works.

Rafael should follow AWS's documentation to set this up. His memory store requests on Amazon Bedrock use the `managed-agents-2026-04-01` beta header, not `agent-memory-2026-07-22`.